**Do I need my organization's ID to look up its details?**

*I want to fetch information about my organization using the Anthropic Python SDK. Other retrieve methods ask for an ID, so I've been hunting for an org ID to pass in before I even try the call.*

You can stop hunting, because this method accepts no arguments at all. Call `retrieve()` directly on `client.organization`:

```python
org = client.organization.retrieve()
```

The SDK sends GET /v1/organizations/me, a path that ends in `me` and has no ID placeholder to fill. What you receive is an `OrganizationInfo` object. That sets it apart from calls such as `client.organization.api_keys.retrieve(api_key_id)`, which do require an identifier.